**`pattern` and `changed_validated`: pointers into the request only**

`pattern` and `changed_validated` are fields of the `anthropic-thinking-prefix-mismatch` response header, which the Claude API sometimes sends when an edit to earlier history invalidates a thinking block on a preserved-thinking model such as Claude Fable 5.1. They hint at the edit's shape and the first changed path in the request. The header is unpublished and may change or stop without notice. Neither it, the `input_transformations` array nor the 400 text identifies a line of application code. A diff of consecutive requests shows what changed at that path, and a code scan shows which code wrote it.